A DevOps engineer is scripting the Azure steps that let Anthropic use a company-held key for a meeting-notes summarizer. The script worked once, then stopped on its second run with an "already exists" error.

The step in question belongs to customer-managed encryption keys (CMEK) with Azure Key Vault. It creates Anthropic's service principal, the entry for Anthropic's application in the company's Entra tenant:

```bash
az ad sp create --id 8635ae1a-3e5d-44e8-a4ed-e0f614466f87
```

On success, copy the `id` field from the output. When the command exits with "already exists", the service principal is in place, and this command retrieves its `id` instead:

```bash
az ad sp show --id 8635ae1a-3e5d-44e8-a4ed-e0f614466f87 --query id -o tsv
```

That `id` is later passed as `--assignee-object-id` when assigning the role on the key.